A drone-mapping company connected its GitHub project to the agent that labels customer issues, and the team now wonders whether that connection is worth its cost.

A toolset from an MCP server (a server that supplies tools), attached through the MCP connector, can be deferred rather than loaded. On August 19, 2026, Anthropic tested a public GitHub MCP server on Claude Sonnet 5, three runs per arm. Deferral lowered cost from $0.70 to $0.56 per run, or 20%, and both arms scored 17, 16 and 16 of 20 issues.

The two arms behaved differently. Each loaded run called the server's `issue_read` tool 3 or 4 times. The deferred runs never called any of the server's tools, and those requests included no tool search tool. If the company's labels depend on reading GitHub issues, the team should check tool calls and accuracy after deferring.